The many-image dimension error in Claude Code reads:

```text
An image in the conversation exceeds the dimension limit for many-image requests (3000px). Run /compact to remove old images from context, or start a new session.
```

The pixel figure it displays is the limit named in the API's error. If the message names `/compact`, run that at the Claude Code prompt to clear old images from context; otherwise, or if you prefer, start a new session with fewer images.